**Q: My plan-mode agent in the Claude Agent SDK for Python keeps putting its plan somewhere on disk, and my script can't find it. Is there wording that helps?**

Yes. With `permission_mode="plan"`, an agent may output the plan as text or save it with the Write tool, either to `~/.claude/plans/` or to a custom path. The Claude Cookbook chief of staff notebook, configured for `claude-opus-5-5`, gives three instructions in its prompt:

- Do not use the Write tool, which avoids file-system detours.
- Output the plan directly in the response, so it flows through the message stream.
- Wrap the plan in XML tags (`<plan>` and `</plan>`), so it can be cleanly extracted from a verbose response.

The agent may still save a file despite these instructions, so the notebook also captures Write tool calls and checks `~/.claude/plans/` as fallbacks.